**Modeling Linked billing in your own database**

Developers who store Linked billing data often start with one row per customer company. The better unit is the customer's Claude organization, and the rules of this beta Claude API feature explain why.

The central object is the *user profile*, a record in your own organization that represents a customer. Its ID travels with every request that bills that customer and is how Anthropic identifies the payer. Inside one app the relationship is one-to-one in both directions: an organization links to a single profile of yours, and a profile links to a single organization. Settle the mapping before your first customer links.

The customer chooses the organization while approving your app, so the number of rows depends on how their teams work. Four teams in one shared organization need one profile between them. Four teams with four organizations need four.

| Customer | Claude organization | Profile |
| --- | --- | --- |
| Harbor Labs (all teams) | shared | existing profile, reused |
| Orchard Co. research | research | new |
| Orchard Co. sales | sales | new |

Harbor Labs shows that a profile need not be new. Any existing profile that isn't archived can be linked, and linking leaves its ID and usage history unchanged, so your stored references stay valid.

For the new rows, create each profile once with the Python SDK and save the ID, because every create request makes another profile, even with the same `reference_id`:

```python
client = anthropic.Anthropic()

profile = client.user_profiles.create(
    name="Orchard Co. research",
    external_user_details={"reference_id": "orchard_research"},
)

print(profile.id)
```

If Anthropic has limited your organization to billing customers, also send `"access_type": "passthrough"`, or you can't bill the profile.